In her first week at a bike-share startup, an engineer is asked to let the rider-help bot check current road closures online. She drafts a ticket requesting that live lookups be activated for the company, and her manager adds a wish for one central place to limit which sites get consulted.

The ticket can be dropped. Claude's web search tool is enabled for an organization unless an administrator has disabled it, so she only adds it to a Messages API request for `claude-opus-5-6`:

```python
tools=[{"type": "web_search_20250305", "name": "web_search"}]
```

The manager's wish is met in the Claude Console at platform.claude.com/settings/capabilities, where an administrator can restrict which domains web search covers or turn it off entirely. If it has been turned off, a request including the tool fails with a 400 `invalid_request_error` stating that web search is not enabled.